**Five misconceptions about IAM on Claude Models on Google Cloud (Anthropic managed)**

**"Roles are assigned on the workspace."** Google Cloud IAM roles for this platform are granted on the Google Cloud project. A workspace or the Anthropic organization is where the permissions are checked.

**"`messages.create` covers token counting."** It authorizes `POST /v1/messages` only. The route `POST /v1/messages/count_tokens` has a separate permission, `messages.countTokens`. Both come with `roles/claude.user` and `roles/claude.admin`, and `roles/claude.viewer` has neither.

**"A viewer sees a batch's metadata but not its output."** One permission, `messageBatches.get`, authorizes both `GET /v1/messages/batches/{message_batch_id}` for metadata and `GET /v1/messages/batches/{message_batch_id}/results` for the results. All three predefined roles hold it, so an identity with `roles/claude.viewer` can download batch results. The same three roles hold `messageBatches.list`, which authorizes `GET /v1/messages/batches`.

**"A new skill version is a create, and removing one is a delete."** Both operations count as updates to the skill. `POST /v1/skills/{skill_id}/versions` and `DELETE /v1/skills/{skill_id}/versions/{version}` need `skills.update`. The permission `skills.create` applies to `POST /v1/skills`, which makes a skill, and `skills.delete` applies to `DELETE /v1/skills/{skill_id}`, which removes one. These three permissions appear in `roles/claude.user` and `roles/claude.admin` but not in `roles/claude.viewer`.

**"Deleting workspace resources takes the admin role."** `roles/claude.user` already holds the write permissions on workspace resources. What `roles/claude.admin` (Claude Admin) adds on top of everything in `roles/claude.user` is the set of permissions checked on the Anthropic organization, such as `externalKeys.*` and `usageAnalytics.list`. A developer who deletes a skill needs Claude User, while someone who needs `usageAnalytics.list` needs Claude Admin.